A genealogy service handles scanned family records in several ways: single questions, token estimates, bulk overnight jobs and file uploads. Its engineer wants one pre-flight check that rejects oversized payloads before sending them to Claude, and asks what number to use.

One number will not do, because the first-party Claude API sets a maximum request size for each endpoint type:

| Endpoint type | Maximum request size |
| --- | --- |
| Messages API | 128 MB |
| Token Counting API | 128 MB |
| Batch API | 256 MB |
| Files API | 500 MB |

The check should therefore look up the limit by destination. A 200 MB payload is too large for the Messages API or the Token Counting API, yet it is within the maximum for the Batch API and the Files API. Going over a limit returns a 413 `request_too_large` error. These figures apply to the first-party API only; the API overview covers limits on other platforms.